Noor runs a small branding agency and shares a project tracker with clients. The Excel file she got from Claude in Claude.ai has the right content, but its look is too ordinary for a studio that sells design.

Claude can opt for certain default fonts, colors and styles in what it creates. For a differentiated result, Noor should request specific changes, because specificity drives better design. One request handles color:

```
Choose a color scheme that's unique and aesthetically beautiful—avoid standard blues and grays
```

Another handles type:

```
Select typography that feels modern and confident, not generic corporate.
```

Both requests state the quality she wants and also name what to avoid: standard blues and grays in the first, a generic corporate feel in the second. That gives Claude more direction than a general request to make the tracker look nicer.